**No more home-made skills and hooks in repositories**

Ibrahim heads engineering operations at a telecom vendor, where every repository and home directory has collected its own Claude Code skills and hooks. The managed setting `strictPluginOnlyCustomization` blocks skills, agents, hooks, and MCP servers from user and project sources, and it stops skills-directory plugins loading. A value of `true` covers all four types; an array drawn from `skills`, `agents`, `hooks`, and `mcp` covers some:

```json
{ "strictPluginOnlyCustomization": ["skills", "hooks"] }
```

By itself it doesn't restrict which plugins users install, and it doesn't reject the CLI flags that sideload plugins, agents, and MCP servers. Ibrahim pairs it with `strictKnownMarketplaces`, the allowlist of marketplace sources, and `disableSideloadFlags`, which rejects flags such as `--plugin-dir`.